Sending a message, calling the Models API, working with files or using Claude Managed Agents on Claude Platform on AWS all need the request to state its target workspace. That information travels in a header named `anthropic-workspace-id`, which is mandatory for inference and resource requests like these. Admin API calls are the exception and can be sent without the header.